An inventor holds several patents, most unrelated to software tooling. He worries that signing the terms for an Anthropic repository would open his whole portfolio to the company and its users.

Section 3 (Grant of Patent License) of the claude-code-playground Individual Contributor License Agreement (CLA) v2.2 is narrower than that. It covers only patent claims licensable by the contributor that are necessarily infringed by the contribution alone, or by its combination with the Work to which it was submitted. "Work" means the products Anthropic, PBC owns or manages. For those claims, Anthropic, PBC and recipients of software it distributes receive a perpetual, worldwide, non-exclusive, no-charge, royalty-free patent license to make, have made, use, offer to sell, sell, import and otherwise transfer the Work. The license is irrevocable except as Section 3 itself states.